**Reviewing a pull request that names the `pdf` skill in `container` and passes no tools at all. What should my checklist be?**

That request is missing a piece. Every Claude Messages API request that uses Agent Skills needs three things:

1. The call is `client.messages.create(...)`, with no beta header.
2. `container={"skills": [{"type": "anthropic", "skill_id": "<id>", "version": "latest"}]}` selects which skills are available inside the execution container; here the ID is `pdf`.
3. `tools=[{"type": "code_execution_20260521", "name": "code_execution"}]` is present, because skills execute via code execution in the container.

The pull request has the second item and lacks the third, so ask for the code execution tool. Check follow-up calls too, since the three requirements apply to each request and not only to the first.